# Questions about the files in `managed-agents/mcp-server-typescript`

This folder of anthropics/claude-quickstarts holds an MCP server that exposes Claude Managed Agents sessions as tools.

**Why is there no `agents/` directory or `setup.sh`?**
The server drives agents that the workspace already has, so the quickstart creates none. An empty workspace needs `./agents/setup.sh` run first in a sibling quickstart, such as `../chat-sdk` or `../slack`.

**What is `environment.yaml` for?**
It defines the environment that sessions boot from, the single resource this quickstart creates. In the manual stdio setup, you authenticate and then run these two commands. The first creates the environment and appends its ID to `.env` as `CLAUDE_ENVIRONMENT_ID`, and the second registers the server.

```bash
printf 'CLAUDE_ENVIRONMENT_ID=%s\n' \
  "$(ant beta:environments create --transform id --raw-output < environment.yaml)" >> .env
claude mcp add managed-agents -- bun --env-file="$PWD/.env" run "$PWD/src/server.ts"
```

**Which endpoints do the tools in `src/tools.ts` call?**
The file holds nine tool registrations. Eight are tied to endpoints as follows, and the ninth is `wait_for_idle`.

| Endpoint | Tools |
|---|---|
| `GET /v1/agents[/{id}]` | `list_agents`, `get_agent` |
| `POST /v1/sessions` | `create_session` |
| `GET /v1/sessions/{id}` | `get_session` |
| `POST /v1/sessions/{id}/events` | `send_message`, `interrupt` |
| `GET /v1/sessions/{id}/events` | `list_events` |
| `POST /v1/sessions/{id}/archive` | `archive_session` |

**What does the `Dockerfile` cover?**
It deploys the HTTP path, and it is meant for Fly, Railway, Render or Cloud Run.

**Why is `bun.lock` committed?**
The Docker build installs from it using `--frozen-lockfile`.